# Update checklist for computers that run both Claude Desktop and Claude Code

Use this list if your computers' managed settings contain `allowedAdminConsoleOrgUUIDs`, the setting that names your Enterprise Admin Console organization on computers where developers need an Anthropic API key.

- **Find every organization with server-managed settings.** These are settings that an organization supplies to Claude Code sessions. If your company has a claude.ai or Claude Console organization with them, add its ID to the array first, and let developers update afterward.
- **Know the Claude Code threshold.** Starting with Claude Code 2.1.337, the server-managed settings of an organization missing from the list are limited. Earlier versions apply them without those limits.
- **Know the Claude Desktop threshold.** Standard Claude Desktop 19.9903.0 and later impose limits as well, for the sessions that the app starts. Such a session keeps the unlisted organization's restrictions. It goes without that organization's environment variables, OpenTelemetry collector, plugins, and model. Reaching either threshold is enough to trigger limits, so finish the list before the first of the two updates.
- **Set `parentSettingsBehavior` where Claude Desktop runs on your provider.** The value is `"merge"`. Otherwise Claude Code discards the settings that Claude Desktop passes to its sessions, including the sandbox for Code sessions.

Managed settings for such a computer, with placeholders for the two IDs:

```json
{
  "allowedAdminConsoleOrgUUIDs": ["your-id", "other-id"],
  "parentSettingsBehavior": "merge"
}
```